**`capp_` IDs and Bundle targets**

A `capp_` ID identifies a Claude Tag Bundle, a named set of access such as connectors and repositories. Send it to list the Bundle's targets, meaning its attachments to Slack channels and workspaces. The Python loop below pulls further pages on its own. Targets don't reveal all of Claude's access. The Claude Tag API is a beta for Claude Enterprise organizations only.

```python
import anthropic

client = anthropic.Anthropic()

targets = client.beta.organization.claude_tag.bundles.targets.list(
    "capp_011CZkZjLP1cWxj5EtMmdgbq"
)

for target in targets:
    print(f"{target.id}: {target.type}")
```